The `status` field is absent from a successful `RepResult`, the per-repetition record in hillclimb state schema v2 (`state.json`, claude-api skill eval reports). It appears only when the repetition is not `'ok'`, with `'truncated'` as one such value. A record that carries `status` still has `scores`, but as an empty object.

```json
{ "rep": 2, "status": "truncated", "scores": {} }
```